**Who places the breakpoints when the server holds the history?**

The developer does. It is tempting to strip prompt caching logic out of a Claude Messages API client once the server starts keeping the conversation between turns, on the theory that stored history must be cached history. It isn't: nothing gets cached automatically, and the breakpoints have to be chosen as they were before, with attention to a few caching limits that differ in this mode. The feature that holds the conversation, message threads (beta, set through the `thread` field), is separate from prompt caching.